Marcus maintains a billing service and keeps a careful list of permission rules in the repository's `.claude/settings.json`. After he starts sending tasks to Claude in the cloud, he sees most commands run with no prompt, and his rules seem to have no effect.

This is how Projects in Claude Code work (public beta on Pro, Max, Ultra, Team, and Enterprise plans). A project runs each task as a thread, which is a cloud session unless it's run on your own computer. Threads run in auto mode when it's available, and in that mode most tool calls go through without asking. Cloud threads don't read permission rules from a repository's `.claude/settings.json`.

For his cloud threads, Marcus therefore relies on two things: auto mode and the approvals he gives. When a thread does ask for approval, he answers the prompt inside that thread.